Quiz night at a chain of pubs runs on an app that asks Claude Opus 5 to write a "recent events" round. The developer has to decide which months the questions may cover without supplying any reference material.

The relevant figure is the reliable knowledge cutoff, the date through which a model's knowledge is most extensive and reliable. For Claude Opus 5 it is May 2026. The training data cutoff is listed separately and is also May 2026.

The release date is a different thing: Claude Opus 5 was released July 24, 2026, after both cutoffs. The developer can therefore limit unaided questions to events through May 2026. For anything later, the app should include the facts in the prompt so that Claude Opus 5 works from supplied text.